"Also check the Friday flights," an employee writes to a conference-planning bot in the company chat. At that moment the latest response has `stop_reason` `tool_use` and an `mcp_tool_use` block with no result. The bot's code normally attaches new text to whatever message goes out next.

The bot uses async tools on the Claude Messages API, which let Claude answer a user's next message while a slow custom call, marked `status: "running"`, continues. A restriction applies here, though. As long as a server tool call, an MCP connector call, or a run of Claude's code (programmatic tool calling) is unfinished, the `user` message can contain only `tool_result` blocks.

The bot therefore stores the employee's text, sends only its tool results, and inspects each new response. Once a response leaves none of those calls or code runs unfinished, the stored text goes into the next `user` message.